**Where the code went in a moved Claude Science chat**

Code that Claude ran in the Claude Science app won't appear inside a moved chat. Look in the project, where most of it arrives as separate files along with its printed output (HIPAA-enabled organizations don't get that output unless other moved content repeats it). Some things aren't in Claude anywhere: replies from helper agents, results from other tools, earlier versions of edited messages, bookmarks, side chats and unsent comments. Older file versions, hidden files and files resembling credentials are also left in their original location.